# Worked example: a memory store on Google Cloud (Anthropic managed), from name to mount path

A team wants its agent to keep release notes in a memory store, the workspace-scoped container for agent memories that a Managed Agents session mounts as a directory. The team uses Claude through Google Cloud, Anthropic managed.

**Step 1: send the request.** The URL names the project, the `global` location and the workspace, followed by `invoke/v1/memory_stores`. The token comes from application-default credentials, and the beta header is needed because the endpoint is in beta.

```bash
curl https://claude.googleapis.com/v1/projects/$ANTHROPIC_GOOGLE_CLOUD_PROJECT/locations/global/workspaces/$ANTHROPIC_GOOGLE_CLOUD_WORKSPACE_ID/invoke/v1/memory_stores \
    -H 'Content-Type: application/json' \
    -H 'anthropic-version: 2026-10-21' \
    -H 'anthropic-beta: agent-memory-2026-07-22' \
    -H "Authorization: Bearer $(gcloud auth application-default print-access-token)" \
    -d '{"name": "Release Notes -- v2.1"}'
```

**Step 2: work out the directory slug.** Lowercasing the name gives `release notes -- v2.1`. Next, each unbroken run of characters outside the ASCII letters and digits collapses into one hyphen. The single space becomes a hyphen, the four-character run of space, two dashes and space becomes one hyphen, and the period becomes a hyphen. The slug is `release-notes-v2-1`, located under `/mnt/memory/`.

**Step 3: attach and confirm.** The team takes the `memstore_...` value from the response's `id` field and uses it to attach the store through the session's `resources[]`. The session's memory store resource reports the exact path in `mount_path`, which the team reads instead of relying on its own calculation.

**Step 4: interpret `updated_at` afterwards.** The agent writes many memories over the following week, and the store's `updated_at` stays the same, because memory changes don't affect it. When the team later edits the `description`, the timestamp advances. Editing `name` or `metadata`, or archiving the store, would advance it too.